Sales reps for a commercial-cleaning bid writer want a plain answer each morning: can prospects connect their accounts yet? The developer can read it off the OAuth apps page in the Claude Console, which displays a status for each Linked billing app. Linked billing, in beta on the Claude API, lets customers link organizations to an app and be charged for requests billed to them.

| Status | Meaning |
| --- | --- |
| **Testing** | The app hasn't been published |
| **In review** | Anthropic is reviewing the app, or a change to it |
| **Not approved** | Anthropic reviewed the app or change and didn't approve it |
| **Active** | The app is live, and any eligible customer can link |

**In review** and **Not approved** can refer to a change rather than the app's first submission.